**I'd like to track Claude Tag credentials that arrive via setup links, from submission to decision. Event names, please?**

When a person submits a credential for approval through a setup link in claude.ai, the Activity Feed also records these events:

| Step | Event |
| --- | --- |
| Submission | `ccr_agent_proxy_provisioning_link_submitted` |
| Approval | `ccr_agent_proxy_provisioning_link_enabled` |
| Rejection | `ccr_agent_proxy_provisioning_credential_rejected` |

The names aren't parallel. Approval ends in `link_enabled`, and rejection uses `credential_rejected`, so a filter on `provisioning_link_` misses rejections. All three share the prefix `ccr_agent_proxy_provisioning_`. Nothing is recorded while the Compliance API is off for your organization or before it was first turned on. The related Claude Tag API is in beta, for Claude Enterprise organizations only.